**I build my tool schema per request and set `strict: true`. Any HIPAA catch if I fill a `const` or `pattern` with the current patient's record number?**

Yes, and it rules that design out. With structured outputs or tools with `strict: true`, the Claude API compiles JSON schemas into grammars that are cached separately from message content. Those cached schemas do not receive the same protections for protected health information (PHI) as prompts and responses do.

Do not include PHI in JSON schema definitions. The restriction applies to property names, `enum` values, `const` values, and `pattern` regular expressions. Keep the schema generic, with a property name that describes the field rather than the person. Patient-specific information should appear only in message content, where HIPAA safeguards protect it.